**I've built charts in Python for years. In Claude's Data plugin, aren't /create-viz and /build-dashboard basically the same thing under two names?**

No, they produce different outputs. `/create-viz` in the Data plugin for Claude makes Python visualizations, so it is the command closest to the charting that you already do. `/build-dashboard` builds interactive HTML dashboards, which come with filters and charts. The choice depends on the deliverable: for a visualization made in Python, reach for `/create-viz`, and for an interactive HTML dashboard that people can filter, use `/build-dashboard`. Both commands ship in the same plugin in the Claude plugin marketplace.